**Q: Full rate card for Claude Opus 5.6, please. Also, what would batching save on 2M tokens in and 500K out?**

A: Prices per million tokens (MTok) for Claude Opus 5.6:

| Item | Price / MTok |
| :-- | :-- |
| Input | $4 |
| Output | $20 |
| 5-minute cache write | $5 |
| 1-hour cache write | $8 |
| Cache read | $0.20 |

The Batch API discounts input and output by 50%. At standard rates and without caching, your job costs $8 for input plus $10 for output, $18 in total. Sent through the Batch API, the same token counts cost $9.